Running several teammates in Claude Code on a game project, Nadia added an LLM check that a teammate's work is finished. The check says it is not, yet the teammate goes quiet anyway, and she finds the objection only later in its transcript.

That is the default for a prompt hook (`type: "prompt"`) on `TeammateIdle`, and also on `TaskCompleted` at the end of a teammate's turn. When the model returns `ok: false`, the teammate goes idle and the reason appears in its transcript. Setting `continueOnBlock: true` sends the reason to the teammate and keeps it working:

```json
{
  "hooks": {
    "TeammateIdle": [
      {
        "hooks": [
          {
            "type": "prompt",
            "prompt": "The assigned work is finished. $ARGUMENTS",
            "continueOnBlock": true
          }
        ]
      }
    ]
  }
}
```

`TaskCompleted` on a `TaskUpdate` call is a different case: there the turn continues regardless of `continueOnBlock`.